**Q: A teammate says `effort` is just the newer name for the thinking setting in the Claude API, so we should delete `thinking` from our requests. Is that right?**

No, the two parameters do separate jobs. `thinking` decides whether Claude reasons in thinking blocks before it gives its answer. `effort`, set in the Messages API as `output_config.effort`, decides how much work goes into the entire response, including text, tool calls and any thinking.

They overlap in one place. In adaptive thinking mode, where Claude determines when and how much to think, the effort level also shapes how often it thinks and how deeply. Treat `thinking` as the mode selector and `effort` as the control for overall token spend.